**The Wander.md plugin: purpose and parts**

Wander.md is a plugin in the Claude marketplace, listed at claude.com/marketplace/plugins/wander-md. A person adds it to Claude in order to work with notes kept in Wander, and the listing sums up the purpose in one line: "Search, read, create and edit notes in Wander."

Three components come with the plugin. The first is named simply Wander, and its role is to connect to mcp.wander.md. The other two are called wander-notes and wander-onboarding.

The everyday note tasks belong to wander-notes. According to the marketplace listing, it carries out the four actions from the one-line summary (searching, reading, creating and editing) and adds a fifth, organizing notes. It also deals with material other than notes, keeping images and files in a vault. Two further abilities concern what has already happened to a person's notes: wander-notes shows history, and it undoes changes.

Publishing and deleting are worded differently from the rest of that list. The listing says that wander-notes "publishes or deletes a note when asked," so both actions are tied to a request.

The similar names refer to different things. Wander.md is the plugin as a whole. Wander is both the place where the notes are searched and edited and the name of the component that makes the connection. The address mcp.wander.md is what that component connects to.